A `tool_removal` block is the announcement that a tool is withdrawn from a running Claude API conversation. It travels in an appended `role: "system"` message that follows a user message, and it needs the beta `mid-conversation-tool-changes-2026-07-01`. The tool's definition remains in the `tools` array even though its provider is gone, because models with preserved thinking (for example Claude Fable 5.2 and Sonnet 5.5+) check each replayed thinking block against the tools originally sent. Should a call to the withdrawn tool still arrive, the application answers it with an ordinary "not available" error.